**First agent here, written with Anthropic's Python SDK. Claude asked for my weather tool and I have the answer. How do I hand it over without breaking thinking?**

Build one `tool_result` for each `tool_use` block, linking the two through `block.id`. Then call `client.messages.create` again with the same `model`, `max_tokens`, `thinking` and `tools` as the first request. In this example, `response` is the first reply from Claude Opus 5.6 and `weather_tool` is your tool definition. The `messages` list holds the original question, the unchanged `response.content` (which preserves any `thinking` blocks) and your results.

```python
tool_results = [
    {"type": "tool_result", "tool_use_id": block.id, "content": "Current temperature: 64°F"}
    for block in response.content
    if block.type == "tool_use"
]

continuation = client.messages.create(
    model="claude-opus-5-6",
    max_tokens=16000,
    thinking={"type": "adaptive", "display": "summarized"},
    tools=[weather_tool],
    messages=[
        {"role": "user", "content": "What's the weather in Lisbon?"},
        {"role": "assistant", "content": response.content},
        {"role": "user", "content": tool_results},
    ],
)
```